**Code review dispute: is `thinking: { type: "adaptive" }` redundant?**

*A colleague wants to delete that line from our shared Claude API helper. I think it changes behavior. Who is right?*

That depends on which models the helper calls. On Claude Opus 5.6, Claude Sonnet 5.6, Claude Opus 5.5 and Claude Opus 5, your colleague is right: a request with no `thinking` field is equivalent to one that sends `{ type: "adaptive" }`, so adaptive thinking runs either way.

For Opus 4.8 and Opus 4.7 you are right. Omitting `thinking` on those two models meant no thinking, so deleting the line would switch reasoning off for them. If the helper serves models from both groups and you want thinking everywhere, keep the explicit `thinking: { type: "adaptive" }`.